No fixed file count restricts what can be added to a Claude project. What bounds the collection is Claude's context window, since everything uploaded has to fit inside it in total. Each individual upload also has a ceiling of 30MB, so a 45MB document is too big to be a project file. Depending on how much content gets extracted, further token limits may come into effect too.